**Three kinds of change to flag in a Python SDK pull request**

If a pull request makes the Anthropic SDK for Python diverge from the other SDKs, its author should say so plainly. The same applies when the pull request changes how the SDK behaves, or when it changes something at the wire level, meaning in the HTTP traffic. The contributor guide CLAUDE.md in anthropics/anthropic-sdk-python groups these three cases into one pull request instruction, which opens with the words "Call out".